**Recognizing `msg_...` and `toolu_...` IDs when debugging Claude API calls**

Two ID prefixes appear in diagnostic output from a tool-using Claude Messages API call. An ID starting with `msg_` identifies the response itself, while one starting with `toolu_`, like `toolu_014FismJG9gGgQfUSw9WVjGs`, identifies a `tool_use` block in which Claude requests a tool. A run on Claude Sonnet 5.5 printed this summary:

```text
Response ID: msg_011Cfdj5KspNpopEXyAhbhct
Stop reason: tool_use
Model: claude-sonnet-5-5
Content blocks: 3 blocks
```

In the Anthropic Python SDK, those lines come from `response.id`, `response.stop_reason`, `response.model` and the length of `response.content`.